**Asking versus inferring when tool input is incomplete**

A user message can leave out a value that a tool marks as required, such as a `location` for a weather lookup. In the Claude API, the model may then ask for the missing value or fill in something reasonable. Inferring a value is a possibility with Claude Sonnet, which might also ask, especially when prompted to think ahead of its tool request. The model family far more likely to notice the absent parameter and request it is Claude Opus. This tendency applies to Opus and Sonnet as families, with no specific version attached.